# Review Notes: A Morning PR Check Scheduled in Claude Code

**Proposal under review.** A teammate wants Claude Code to look at open pull requests (PRs) every morning before anyone starts work, when laptops are still shut down. The draft sets up a desktop scheduled task with this prompt:

```text
look at the PRs
```

**Comment 1: the location doesn't match the need.** Claude Code has four options for recurring work, namely cloud scheduled tasks, desktop scheduled tasks, GitHub Actions and `/loop`, and you pick among them by where the task should run. A desktop scheduled task executes on your machine via the desktop app. Its strength is direct access to local files, tools and uncommitted changes, and this review uses none of those. For a job that should run even with the computer off, use a cloud scheduled task. It runs in the cloud, Anthropic-managed by default, and is configured at claude.ai/code/routines. If the team later wants it started by an API call or a GitHub event, cloud scheduled tasks support those triggers in addition to a schedule.

**Comment 2: the prompt leaves too much open.** A scheduled task works autonomously and has no way to ask clarifying questions. The draft doesn't say which PRs count, what a finished review looks like, or where the findings go. State what success looks like and what to do with the results.

**Suggested replacement:**

```text
Review open PRs labeled `needs-review`, leave inline comments on any issues, and post a summary in the `#eng-reviews` Slack channel.
```

This version names the scope (the `needs-review` label), the action (inline comments) and the destination (a Slack summary).